**How do I pick which Claude products get a connector, and what is the "Microsoft 365" checkbox?**

In the Claude for Government connector wizard, tick the products that should receive the connector under **Apply to**. The connector is delivered only to the products you select.

The **Microsoft 365** option is the Claude for Microsoft 365 add-in, and it has two limits. The add-in cannot receive a connector that uses OAuth, which covers both **OAuth (members sign in)** and **OAuth (pre-registered app)**. It also cannot receive a connector that has any tool switched off under **Tool policy**. A connector meant for the add-in therefore needs non-OAuth authentication and no switched-off tools.